**What the loading message does not tell you**

"This attestation may have a comment that couldn't be loaded," shown on claude.ai's Security posture page, reveals nothing about the particular attestation you are viewing. The message appears on every attestation, those with a comment and those without one. It says nothing about your permissions either, because it does not depend on role. An Owner might get it just as another member does.